**I'm nervous that my brand-new deny rules will lock colleagues out of Claude. Can Inference hooks show me verdicts on real traffic first?**

Yes, with shadow mode. On the Inference hooks settings page (Claude Enterprise only), open **Failure handling** and set **Mode** to **Shadow mode**. After that, turn on **Enforce verdicts** and confirm. Keep that order, because if enforcement is on while **Mode** is **Allow the request** or **Block the request**, a deny blocks the request.

In shadow mode, your AI security server receives whatever you chose to check and returns verdicts, and a deny blocks nothing. **Enforce verdicts** still has to be on: with it off, the server is never contacted and you have no verdicts to evaluate.